**Q: How do I manage which workspaces a service account has through the Claude API?**

Use the `workspaces` path beneath the service account. In the Claude API beta reference, Add Workspace To Service Account is a `POST` to it, and List Workspaces For Service Account is a `GET` on it. Remove Workspace From Service Account is a `DELETE` that also names the workspace's ID.

```
POST   /v1/organizations/service_accounts/{service_account_id}/workspaces
GET    /v1/organizations/service_accounts/{service_account_id}/workspaces
DELETE /v1/organizations/service_accounts/{service_account_id}/workspaces/{workspace_id}
```

All three need an OAuth access token with the `org:admin` scope. Such a token comes from `ant auth login --scope org:admin` or from a workload identity federation rule, and Admin API keys are not accepted.